**What `console.url` accepts on a self-hosted Managed Agents server**

`console.url` holds the console's address on a self-hosted Claude Managed Agents server, and risk detection emails have no link to the console until it is set. A valid value uses `https` and has only a scheme, a host, and a port, as in `https://agents.example.com:8443`. The log message `console.url is not an https URL` asks for an `https` address. The message `console.url carries a path` asks you to cut whatever follows the scheme, host, and port. Restart the server after editing the value.